`phone_sms:master` is a Zoom classic OAuth scope described as "View and manage all sub accounts' Zoom Phone SMS information". Despite the word "manage", the four APIs associated with it in `classic-scopes.md`, a reference in the Zoom plugin of Anthropic's knowledge-work-plugins repository, are all Get calls: Get user's SMS sessions, Get account's SMS sessions, Get SMS by message ID, and Get SMS session details. Post SMS message is not listed under this scope.